**Q: Claude Code offered me "Resume from summary" when I reopened a session. Worth picking? Also, is "Don't ask again" limited to that one prompt?**

Select **Resume from summary** when you want to use less of your usage limit. With that option, Claude Code continues from a saved background summary of the conversation.

**Don't ask again** reaches further than the dialog it appears in. The dialog with **Resume from summary** is different from the "Resume this conversation?" dialog, which estimates the share of your 5-hour usage limit that a saved conversation alone would use. Selecting **Don't ask again** in the summary dialog turns off the "Resume this conversation?" dialog as well, so you stop seeing that estimate when you resume.